**Q: My goal is a therapy for a particular disease, and I have no loyalty to any method. Which strategy fits me in the bio-research plugin's framework?**

That description matches fixing the application, one of the strategic choices in the Parameter Fixation Strategy reference of Anthropic's bio-research plugin. The application is the practical use or goal of a project, and the reference says that fixing it is good if you have a specific translational goal. The system and the tool are left to float, which enables trying multiple approaches and testing in different models. The reference illustrates the stance with this statement: "I want to treat disease X; I'm open to any validated approach".